How much English-level performance carries over to Spanish, Brazilian Portuguese, French, Italian and German? In that order, Claude Haiku 5.5 retains 98.1%, 98.1%, 97.7%, 97.7% and 97.4%. Claude Sonnet 5.6 retains 99.2%, 99.1%, 99.0%, 99.0% and 98.8%. Claude Opus 5.6 reaches 99.6%, 99.3%, 99.2%, 99.3% and 99.1%, and Claude Fable 5.2 reaches 99.8%, 99.4%, 99.6%, 99.5% and 99.5%. Each baseline is the model's own English score, so the numbers aren't a model ranking. The test is zero-shot Global-MMLU.